An engineering director finds that none of her staff can bring their mockups over from the site that is closing. Her organization has zero data retention (ZDR) for Claude Code, and for such organizations artifacts are off until an owner turns them on. Projects can move from standalone Claude Design (claude.ai/design) to Claude only after an owner does so in Organization settings > Artifacts.

ZDR doesn't cover artifacts. Moved projects are kept until deleted, unless the organization has a retention period that covers artifacts.

That leaves two paths. The owner can turn artifacts on so people can move their projects under those terms, or leave artifacts off, in which case people download their projects before the standalone version closes on December 14, 2026.